Last month Aiko, an executive director, had Claude turn her senior meals program data into an Excel dashboard, and her trustees liked it. Now a colleague wants matching dashboards for four more programs and a separate donor report, all by Friday.

Expansion should wait. The next step after a first Claude-built program dashboard is to get comfortable updating it regularly and to let it become part of the organization's quarterly routine. Only once that feels effortless is it time to grow in any of three directions: additional programs, more sophisticated analysis, or reports tailored to a specific audience.

So Aiko puts the meals dashboard update on each quarter's calendar and parks the colleague's list. The caution has a reason: organizations that try to visualize everything simultaneously often abandon the effort once it becomes overwhelming.